Marisol, a freelance translator, has just set up her Mac so she can text her Claude Code assistant from her phone. She hasn't configured anything else, and she wonders whether a client who texts her tonight will end up talking to the assistant.

That won't happen. The iMessage channel plugin for Claude Code, from the anthropics/claude-plugins-official repository, keeps its access settings in one file:

```
~/.claude/channels/imessage/access.json
```

When that file doesn't exist, the plugin acts as though the policy were `allowlist` with empty lists. Under `allowlist`, texts from unlisted senders are dropped silently, and with nobody listed, only self-chat passes. Self-chat means messages Marisol sends to herself from a device signed into her Apple ID. To let someone else through later, she can run `/imessage:access allow <address>`, which edits the file.